**I only want one crowded slide fixed. How do I ask Claude without it redoing my whole presentation?**

Say exactly what you want changed and where. Claude for PowerPoint can target individual slides or elements, and it makes pinpoint edits without regenerating the entire deck, so a specific prompt is the recommended approach. You can name the slide in your request, as in "Simplify the text on slide 3, it's too dense," or select a slide and tell Claude what to change on it. A range works too: "Restructure the storyline across slides 4 to 7." Review the changes before you finalize the deck.